Two volunteers run a genealogy site. One uploads scanned family letters to Claude Platform with her credential. The other builds a chat feature with a different credential and can't reach any of the letters, though both belong to the same organization and share one bill.

The likely cause is that they are working in different workspaces. A workspace is a division of an organization that separates projects, environments or teams. A Claude API request runs in exactly one workspace and can access only the resources inside it. The chat feature's requests have to run in the workspace that holds the letters. The `anthropic-workspace-id` response header shows which workspace a request's credential resolved to, so comparing it across both credentials settles the question.

Organization-level requests, such as Admin API calls, are the exception. They don't run in a single workspace, and that header is absent on Admin API responses.